**Decision guide: disable or uninstall the Claude Code VS Code extension**

There are three ways to stop using the Claude Code extension in VS Code, and they differ in reach and in what stays on the machine. All of them start the same way: open VS Code's Extensions view and select **Claude Code**.

| What you want | What to choose | Result |
| - | - | - |
| The extension off, but still on hand | **Disable** | It is turned off and remains installed |
| The extension off in the workspace you have open | **Disable (Workspace)**, in the **Disable** button's dropdown | It is turned off for the current workspace |
| The extension gone | **Uninstall** | It is removed |

**Pick Disable** for a pause. The extension stays installed while it is off.

**Pick Disable (Workspace)** when one project is the reason. The option is easy to miss because it isn't a separate button. Open the dropdown attached to **Disable** to find it.

**Pick Uninstall** when you no longer want the extension at all, and plan for two follow-up matters. First, the extension leaves data behind after removal, and you can delete that data afterward. Second, the Claude Code CLI, the `claude` command run in a terminal, can reinstall the extension. If you keep using the CLI and want the extension to stay removed, you can keep the CLI from reinstalling it.